DeepSWE, from Datacurve, contains 113 original long-horizon engineering tasks written in five languages, and program-based verifiers decide whether each one is solved. In Anthropic's cost figures for Claude models on this benchmark, cost per task means the total for a run divided by 113. The single-model effort sweeps, which test one model at several effort levels, are one run per setting and are priced from token counts. That pricing takes prompt caching into account but remains an approximation.